**Q: A teammate says `system_message_supported` is safe to try on live sessions because we can always roll it back. True for self-hosted Claude Managed Agents?**

No, a rollback doesn't undo the damage. Setting `system_message_supported: true` in a model's `models.settings` entry makes sessions on that model accept `system.message` events. If your inference provider then refuses a message with the `system` role on that model, every later turn fails in each session that received such an event. Those turns keep failing after you return the field to `false`. The order therefore matters: first confirm that the provider accepts `system`-role messages on this specific model, and only then set the field to `true` in the server's YAML settings file.